**I've got a Claude Tag rule event in the Activity Feed with a `rule_id` but no credential ID. How do I work out which Bundle credential it belongs to?**

Trace it back to the rule's creation:

1. Find the `ccr_agent_proxy_rule_created` event with the same `rule_id`. This step depends on the feed having recorded that event.
2. Read its `injected_credential_id`. A domain entry's event leaves this field unset.
3. Look for a later `ccr_agent_proxy_credential_rotated` event, which marks a secret replaced outside the API, with that ID in `previous_credential_id`. If one exists, its `credential_id` is the credential's new `id`.

The Claude Tag API is in beta and available to Claude Enterprise organizations only.